Events of type `anthropic_access` and `cmek_preserve` are Claude Platform's Access Transparency events. From the time an organization's log is created, every such event recorded for that organization is added to the end of a cryptographically signed record that accepts only appends. Anthropic maintains this record for organizations with Access Transparency enabled and calls it the transparency log, which is currently in beta.